Engineers at a robotics firm ask to run coding sessions on two build servers, and the administrator wants to permit those machines and no others.

On third-party (3P) deployments, Claude Desktop v1.40609.0 (2026-08-27) added `sshHostAllowlist` in beta. Listing hosts in it turns on SSH remote sessions in the Code tab for those hosts, so she lists the two servers; `["*"]` would allow any host.

Unset and empty behave differently. Left unset, SSH sessions stay off unless a Claude Code managed-settings file on the device already allows hosts. An explicit `[]` keeps them off even then, provided the configuration is admin-delivered, meaning through device management or trusted remote delivery. On a self-configured install, the device's allowlist still applies despite the `[]`.